A team checking whether its installed Claude SDK has dropped `managed-agents-2026-04-01` from Claude Managed Agents memory store calls can compare version numbers with those announced on July 2, 2026:

| SDK | Version |
|---|---|
| C# | 12.35.0 |
| CLI | 1.16.0 |
| Go | 1.56.0 |
| Java | 2.48.0 |
| PHP | 0.36.0 |
| Python | 0.116.0 |
| Ruby | 1.55.0 |
| TypeScript | 0.110.0 |

Each of these versions attached a different beta header to all memory store calls, namely `agent-memory-2026-07-22`. Explicit `betas` values on such calls had to be swapped by hand, not extended.